A session with a long event history raises a practical problem: list endpoints in the Anthropic CLI (`ant`) paginate automatically, and you may want just 50 results overall. Changing the size of each page the server sends, which is what `--limit` controls, leaves the total uncapped. The total across pages is bounded by a different global flag, `--max-items`:

```sh
ant beta:sessions:events list --session-id session_01... --max-items 50 --format jsonl
```